Installing Claude's GitHub App on a github.com organization meets only one of two conditions, since the organization must also be connected in claude.ai. With GitHub Enterprise, the host has to be set up in claude.ai, and the organization needs that host's GitHub App installed. Meeting the conditions for its host makes it a connected GitHub organization for Bundle repositories in the beta Claude Tag API, available only to Claude Enterprise organizations.